**Why doesn't exit 2 block in my Claude Code Stop hook when the message says "No such file"?**

*My `Stop` hook checks for a report, writes "No such file" to stderr, and exits 2. Claude stops regardless.*

Claude Code took that as a missing script. For `Stop`, `SubagentStop`, `TaskCompleted`, `TeammateIdle`, and a plugin's `UserPromptSubmit` hook, blank stdout combined with stderr containing `No such file` or `can't open`, in any letter case, turns exit 2 into a non-blocking error. If the script path really is wrong, correct it. If the script is fine, as in your case, print `decision: "block"` JSON with a `reason` on stdout and exit 0:

```bash
echo '{"decision": "block", "reason": "The report is missing"}'
exit 0
```